An organization that already holds a commitment with Anthropic can apply it toward a platform for building, managing, and optimizing websites. The option depends on having an existing commitment, and the purchase goes through the Claude Marketplace. The product sold this way is Webflow, whose listing directs buyers to contact the team about the right path for their organization.